# Five mistaken beliefs about Claude Managed Agents sessions, corrected

**"Enabling the web tools is enough to get live data."** It is only half of the setup. A job that reads current web pages needs `web_search` and `web_fetch` at `enabled: true` on the agent. When the environment uses `limited` networking, it also needs the target sites in `allowed_hosts`. With that list empty, enabled web tools return no page or search result. A listed host is open to the sandbox as well.

**"`unrestricted` networking only loosens the web tools."** This mode exists for jobs whose sites can't be listed in advance, and it gives full egress to the entire sandbox. Whoever builds the job should offer it to the user with that warning instead of choosing it for them. If the user accepts, secrets and sensitive files stay out of the sandbox.

**"Send a message for context, then define the outcome."** A session is kicked off by `user.message` or by `user.define_outcome`, never by both. The outcome event is the default when the job is one checkable deliverable, such as an artifact, a report or a PR.

**"An outcome can be given any number of iterations."** The `max_iterations` field of `user.define_outcome` is optional and defaults to 3. A value such as 5 is accepted, and the ceiling is 20.

**"The event stream replays what happened earlier."** A session's stream carries only the events that occur after it opens. A client therefore opens it before sending the message, as in this TypeScript SDK code, where `client` is an `Anthropic` instance and `session` already exists:

```typescript
const stream = await client.beta.sessions.events.stream(session.id);
await client.beta.sessions.events.send(session.id, {
  events: [{ type: "user.message", content: [{ type: "text", text: "Review the auth module" }] }],
});
```